# Code review: a Flask handler for Claude Managed Agents webhooks

This Python handler notifies a user when a Claude Managed Agents session is waiting for input. Webhooks are in beta on the Claude API and Claude Platform on AWS (beta header `managed-agents-2026-04-01`). `notify_user` is the application's own function.

```python
@app.route("/webhook", methods=["POST"])
def webhook():
    body = request.get_json()
    notify_user(body["id"])
    return "", 200
```

**The signature is never checked.** Install `pip install "anthropic[webhooks]"`, pass the raw body and headers to `client.beta.webhooks.unwrap()`, and answer 400 on `standardwebhooks.WebhookVerificationError`, which covers invalid signatures and stale payloads.

**The wrong ID is used.** Every payload has top-level `type` (`"event"`), `id` (such as `whe_...`) and `created_at`. The `data` object holds `type`, `id`, `organization_id` and `workspace_id`. The session ID (`sesn_...`) is `data.id`.

**There is no dispatch or fetch.** Switch on `data.type`, then retrieve the resource by ID.

**Repeats cause double notifications.** One event can be delivered several times. Its top-level ID identifies the event rather than the delivery and equals the `webhook-id` header, so a repeated ID is a retry to discard.

```python
from flask import Flask, request
import anthropic
import standardwebhooks

client = anthropic.Anthropic()  # reads ANTHROPIC_WEBHOOK_SIGNING_KEY from env
app = Flask(__name__)
handled = set()  # in-process only, for illustration


@app.route("/webhook", methods=["POST"])
def webhook():
    try:
        event = client.beta.webhooks.unwrap(
            request.get_data(as_text=True),
            headers=dict(request.headers),
        )
    except standardwebhooks.WebhookVerificationError:
        return "invalid signature", 400

    if event.id in handled:
        return "", 204

    if event.data.type == "session.status_idled":
        session = client.beta.sessions.retrieve(event.data.id)
        notify_user(session)

    handled.add(event.id)
    return "", 204
```

The 204 works because any `2xx` acknowledges the event. A `3xx` would disable the endpoint at once, while other failure responses are retried.